# Review checklist for a synthesized enterprise-search answer

The knowledge-synthesis skill, which belongs to the enterprise-search plugin in Anthropic's knowledge-work-plugins GitHub repository, gives Claude a list of anti-patterns and a set of summarization rules. A draft answer can be checked against them with the questions below.

**Organization**
- Is the answer grouped by topic? The skill names listing results source by source as an anti-pattern. Its example of the fault is "From ~~chat: ... From ~~email: ... From ~~cloud storage: ...", where the `~~` names are placeholders for connected tools.
- Can the reader find the answer quickly? Burying it under an explanation of methodology is an anti-pattern.

**Content**
- Does every included result bear on the question? A result that is irrelevant should not appear just because it matched a keyword.
- Has useful detail survived? Summarizing so aggressively that it is lost is an anti-pattern, and the rules tell Claude to preserve important nuance and caveats.
- Is there enough detail for the user to decide whether to dig deeper?

**Trust**
- Are all claims attributed to sources? Omitting attribution is an anti-pattern.
- Is uncertain information marked as uncertain? It should not carry the same confidence as well-supported facts, and Claude is to flag confidence levels when appropriate.
- Are disagreements visible? Conflicting information presented without a flag is an anti-pattern, and the skill asks for conflicts to be surfaced explicitly.

**Follow-up**
- If the result set was large, does the answer offer more detail? The skill says that this offer should always be made in that case.